The homepage of a Linked billing app, in the Claude Platform OAuth beta, has three conditions to meet before you publish. It has to be set, either in the **Prove your domain** checklist step or on the **Appearance** tab of the app in the Claude Console. It has to sit on a domain of your own, which rules out a hosting service's shared domain. You also need to be able to edit that domain's DNS records, unless your organization has already proven the domain.